`advisor_tool_result` is the block in which a Messages API response carries guidance from the advisor, the higher-intelligence model that an executor model consults mid-generation. The block belongs to the Messages API format. Claude Managed Agents, which also supports the advisor in beta, does not return advice that way: a session delivers it as thread events on its event stream. An application built on Managed Agents should watch that stream for advisor output.